**`tunnel-ca` Secret is created for my Claude Enterprise MCP tunnel. What about the `ca.key` still on disk?**

That file is the private key of the certificate authority (CA) used by the "Your own CA" option, and the last step of that option is to secure it. What you do depends on where the CA came from. If you just generated the CA, move `ca.key` out of the directory where you created it and into your secrets manager. If you reused an existing CA, for example one that several clusters share, delete the working copy of `ca.key` that you used. Either action comes after the `tunnel-ca` Secret has been created, since the command that builds that Secret reads `ca.crt` and `ca.key` from your directory.